**A contractor's update arrives while a build runs**

An application receives an update from a contractor and wants Claude to see it before the build completes. Sending the bare update as a standalone `user` message is the thing to avoid. The code should also state the update's origin, for example that it's a note from an outside contractor. Both precautions exist because Claude sometimes mistakes outside text for a running call's result. They are the handling rules for relayed text when using async tools on the Claude Messages API.